While tidying a catering proposal, Luis wipes out a paragraph by accident, reverses the change, and then realizes he went one step too far. In Claude Docs, Cmd+Z on a Mac or Ctrl+Z on Windows undoes a change. Redo has two forms: Cmd+Shift+Z or Cmd+Y on a Mac, and Ctrl+Shift+Z or Ctrl+Y on Windows. When he wants to grab everything at once, Select all is Cmd+A (Ctrl+A on Windows). His pricing table is the spot that needs care. Inside a table, Cmd+Y (Ctrl+Y on Windows) repeats the last table action, which helps when he needs the same table action several times in a row.